# Design note: choosing between Claude Opus 5.5 and Claude Sonnet 5.5 for a coding agent

**Question.** Our agent calls the Claude API to fix repository issues. We need a model and an effort level, where effort is the request setting that trades cost for intelligence within one model.

**Evidence.** We rely on Anthropic's runs over 478 SWE-bench Pro coding problems, priced as a customer's organization is metered. The scores are specific to that subset and do not line up with the public leaderboard.

The two models ship with different defaults: `medium` for Claude Opus 5.5 and `high` for Claude Sonnet 5.5. Compared at those defaults, Opus 5.5 solved about 5 percentage points more of the tasks and cost about twice as much. It also did slightly more work per task than Sonnet 5.5.

Dropping Opus 5.5 to `low` reverses the work comparison. There it produced a little over half the output tokens of Sonnet 5.5 at its default and a little over a third of its cache reads. A cache read is prompt content served from the prompt cache. The larger model is therefore not automatically the heavier consumer of tokens, and the effort level decides much of that.

**Dependence on caching.** All of these costs assume prompt caching. Anthropic re-priced the Opus 5.5 runs with every input token at the input price and output unchanged. The cost rose to 2.4 times the metered figure at `low` and 3.3 times at `medium`, then 3.8 times at `high` and 5.4 times at `xhigh` (a single run). Higher effort made caching matter more.

**Decision.** We will turn on caching before any comparison. We will then run three candidates on our own tasks: Opus 5.5 at `low`, Opus 5.5 at `medium`, and Sonnet 5.5 at `high`. They will be ranked by cost per completed task, with solve rate reported alongside.